Facing several hundred laptops, endpoint manager Tom Becker began sketching a script to generate a separate Claude Desktop configuration profile for each employee. He assumed that the address connecting the app to Claude for Government had to include something personal, such as a token or a username.

The script is unnecessary. The bootstrap address, the value of the `bootstrapUrl` setting that points Claude Desktop at Claude for Government, is identical for all devices and all users in an agency:

```text
https://<claude-for-government-host>/gateway-api/user/bootstrap
```

It holds no credentials and nothing about any user, so Tom can safely push one profile to the entire fleet through his device management system. Claude for Government refuses any request to the address that arrives without a signed-in session.